Priya, a data analyst on Windows, lets a script-running agent work on her laptop. Her user folder is already readable to the sandbox, but for this afternoon's run she wants one folder of half-finished notebooks kept out of reach.

Anthropic Sandbox Runtime (srt), whose Windows support is in alpha, handles this with per-session settings. The profile read grant is what lets sandboxed commands read listed parts of the user profile. `filesystem.denyRead` entries and `credentials.files` entries apply on top of that grant, so Priya adds the notebook folder's path to `denyRead` in that session's configuration and leaves the grant alone.

The same applies to `credentials.files` entries that use `mode: "mask"`. On Windows a masked file is unreadable, so a masked entry also restricts what the session can read.